Artemis, the cybersecurity startup that builds on Claude, counts a global financial services company among its customers. Anthropic's case study reports that this customer went from initial integration to over a hundred environment-specific detections within the first week. Those detections covered credential access, lateral movement and persistence techniques that the customer's previous tool had missed entirely.